The Official Rules of Anthropic's 2025 Claude 4 Invite Sweepstakes, a referral promotion for Claude.ai users, penalized attempts to game the drawing. Any robotic, automatic, programmed or similar entry method voided all of a user's entries and led to disqualification, and so did entering more times than permitted. The rules also prohibited using multiple email addresses, identities or devices to exceed the allowed number of entries.